**I've got a customer call coming up and usually spend ages digging up background on the account and who's attending. Does Cowork have anything ready-made for that?**

Use `/call-prep`, a skill in the Sales plugin for Claude Cowork. It prepares you for a sales call with three things: context on the account, research on the attendees, and a suggested agenda. It sits in the same plugin as `/pipeline-review`, which handles a different job: prioritizing deals, flagging risks, and building a weekly action plan. For a single upcoming conversation, `/call-prep` is the one that fits. Where an admin manages plugins, the Sales plugin has to be available to you before you can use the skill.